Recurring complaints to a Shopify store can arrive by email, Facebook Messenger, Instagram DMs, WhatsApp Business or live chat on the website. Uncovering those complaints across all five channels, and prioritizing support tickets across them too, are capabilities claimed in the Claude marketplace listing for the plugin called Shopify Customer Support by Chatway.